**I've seen "10,000" twice for tool search. Same limit or two different ones?**

*Claude API. Also, where does the number 5 come in?*

They're two separate limits that share a ceiling. The tool search tool lets Claude find tools in your catalog on demand, and it has one count limit on the request and another on each search.

On the request side, at most 10,000 tools can be marked `defer_loading: true`, the flag that keeps a definition out of context until a search discovers it.

On the search side, one search returns up to 5 matching tools by default. Claude can change that by setting `limit` in its search input, and the value may be any integer from 1 to 10,000. So 5 is only the default result count, and it can move down as well as up.